# Troubleshooting: workspace rate-limit overrides on the Claude API

These entries cover the Set Workspace Rate Limits endpoint, `POST /v1/organizations/workspaces/{workspace_id}/rate_limits/{rate_limit_id}`.

## Cache-heavy requests are rejected while the organization has headroom

Look for a workspace override of type `input_tokens_per_minute`. That limiter counts all input tokens, including cache reads (tokens read from the cache). The organization's input-token limit on current models is usually of type `input_tokens_per_minute_cache_aware`, which ignores cache reads. A workspace limit of either type is applied in addition to the organization's limit, so the workspace limit can turn away requests that read mostly from the cache even though the organization's limit is not exhausted.

If cache reads should not count, clear the first type and set the cache-aware one. The number here is only an illustration:

```json
{
  "limits": [
    {"type": "input_tokens_per_minute", "value": null},
    {"type": "input_tokens_per_minute_cache_aware", "value": 200000}
  ]
}
```

## The call succeeded but behavior has not changed

Updates from this endpoint take effect within about an hour. A test run minutes after a 200 response may still see the earlier limit, so repeat it once the hour has passed.

## The call returned HTTP 403

Read `error.details.error_code` in the response body. This endpoint can return the code `sandbox_egress_restricted`, which comes with status 403. That code is not the only possible failure, because any method of the API can also return the general HTTP errors. Log the status together with the error code so that the two cases can be told apart.